Sharing published findings is the reason Anthropic may email a participant after a research interview. The stated number is one follow-up email for each research interview that the person takes part in, and Anthropic describes it as a possibility, not a promise. This applies to sessions completed in December 2025 with Anthropic Interviewer, the research survey tool that runs on the Claude Free, Pro and Max plans.